The manager of a university admissions office needs an application for processing transfer requests, and she is unsure how many pieces of it she has to specify herself. With the Pega Blueprint connector for Claude, she describes what she wants, and Claude calls the Blueprint tool to produce a full design in one step. Pega Blueprint is an AI-powered application design tool that Claude reaches via MCP. The generated design covers five things: the case lifecycle stages, meaning the phases that a case such as a transfer request moves through; the steps within each stage; the supporting data objects; the channels; and the personas. All five arrive together from that single call, so she starts from a complete design based on her description.